**`start_block_index` and `end_block_index` in `content_block_location`**

In a Claude Messages API citation of type `content_block_location`, `start_block_index` is the 0-based index of the first cited block in the cited document's `content` array. `end_block_index` is the exclusive 0-based end of the range and is always greater than the start. A citation covering exactly one block has `end_block_index = start_block_index + 1`. For the first block alone, the two fields are:

```json
{"start_block_index": 0, "end_block_index": 1}
```